A 4x increase in content output and a 75% reduction in content creation costs were the two headline figures in one of Anthropic's Claude Platform customer stories. Two further results accompanied them: Claude powered 40% of content generation, and brand voice became more consistent across content. The company featured was Copy.ai, whose go-to-market AI platform helps marketing teams produce content with Claude.